**Q: oncall-kit routine schedules: what happens if I write "8am" with no timezone?**

The schedule defaults to UTC. Anthropic's oncall-kit says in `templates/routines.md`, its file of standing prompts that a human pastes into the incident channel for Claude, to include a timezone in every schedule, and gives "9am {{TZ}}" as the pattern, where `{{TZ}}` is the placeholder for your team's timezone. The weekly handoff routine shows the placeholder in use:

```
@Claude every {{Monday at 8am {{TZ}}}}, run the handoff skill from the repo
for the past week and post the result here.
```

The morning sitrep routine does the same with `{{8:30am {{TZ}}}}`. Check that the timezone is filled in before pasting any scheduled routine.